**Q: I put `speed: null` on a server-side fallback entry in the Claude API, assuming null always means standard speed. Yet my fast mode request's fallback ran fast. Why?**

The meaning of `null` depends on which server-side fallback beta you send. With `server-side-fallback-2026-07-01`, an entry whose `speed` is `null` runs at standard speed, as you expected. With the earlier `server-side-fallback-2026-06-01` beta, `null` is treated as if the field were not set. An unset `speed` runs fast wherever fast mode is available on the fallback model and has room, and standard otherwise, which would explain your result.

Check the beta on your request. To get standard speed, either use `server-side-fallback-2026-07-01` with `null`, or set the entry's `speed` to `"standard"`.